**Q: How often should we publish on each channel, according to the campaign-plan skill?**

The content cadence guidelines in the campaign-plan skill of Anthropic's marketing plugin give a frequency for five kinds of content. A blog gets 1-4 posts per week, depending on team size and goals. An email newsletter goes out weekly or bi-weekly for most audiences. Social media gets 3-7 posts per week per platform, and the number varies by platform. Paid campaigns run continuously during the campaign window, with creative refreshes every 2-4 weeks. Webinars are held monthly or quarterly, depending on resources.